**Glossary: the Claude Compliance API and the tools often confused with it**

**Compliance API.** The endpoints under `/v1/compliance/*` that give Claude Enterprise and Claude Console customers programmatic access to their organization's Activity Feed, a record of activity events. Claude Enterprise organizations can reach more data through it.

**Compliance Access Key and Admin API key.** The two key types for calling the Compliance API once it has been enabled for an organization. The first is created with scoped permissions. Either one can retrieve, filter, and paginate the shared Activity Feed if it carries the `read:compliance_activities` scope. Organizations on Claude Platform on AWS or Claude Models on Google Cloud (Anthropic managed) don't create these keys and use their platform's credentials.

**Audit log export.** A separate feature in claude.ai, found under Organization settings on the Data and privacy page. Owners and primary owners use it to download organization events. The output is CSV only, the lookback window is capped, and chat, file, and project content is out of its reach.

**Analytics APIs.** Anthropic has two: the Claude Enterprise Analytics API and the Claude Code Analytics API. They serve IT, FinOps, and platform teams with aggregated usage and cost figures. Their keys differ from Compliance API keys, and provisioning happens separately.

**OpenTelemetry logging.** Cowork's OpenTelemetry logging and Claude Code monitoring emit telemetry for each event while the activity is happening. Token, cost, and host metadata are included, and the destination is a collector that the customer operates.

**Inference hooks.** An inline control. Each governed prompt goes to the organization's AI security server before inference, and that server can deny it in real time. This is the feature to choose when a prompt must be stopped before Claude processes it.